The reschedule proposal of the daily-production-report skill, in Anthropic's Claude for Manufacturing plugin, depends on two inputs: the schedule export, and changeover or routing data. When the schedule export and routing data are both available, the skill proposes the move fully traced. When it has the schedule export but no routing or changeover data, it still proposes the move and states that changeover time was not accounted for.